claude.ai gives Agent Skills no fixed level of network access. The level depends on user or admin settings, and it might be full, partial or none. Agent Skills are modular capabilities that bundle instructions with optional resources such as scripts, so a bundled script that fetches something from the web might have the access it needs under one configuration and lack it under another. The support article "Create and edit files with Claude" gives more details on this variation. Other surfaces have a single rule: no network on the Claude API and full network in Claude Code.